Model switches that your code doesn't make follow the usual preserved thinking guidance: send the entire conversation each time. A router can change the Claude model, and so can a fallback after a refusal or a server-side fallback. A turn can even be taken by another provider's model. The special case is a turn containing a `fallback` block, which comes with a separate rule about which blocks to omit when sending it back to the Claude API.